The Sourcegraph plugin is a Claude Code plugin listed in the Claude plugin marketplace at claude.com/marketplace/plugins/sourcegraph. Its listing sums it up in one line: "Use Sourcegraph MCP from Claude Code for code search, navigation, history, and Deep Search." MCP is the means by which the plugin connects to the user's Sourcegraph instance, and Deep Search is a Sourcegraph feature. The scope covers all of the user's repositories, which can be searched, navigated and understood directly from Claude Code.